**How retrieved text reaches Claude**

Finding the best-matching chunk of a document does not yet answer the user. Claude has to receive that chunk together with the question, so that information chosen by semantic similarity can act as context for an accurate response. The application therefore merges the question and the most relevant chunk into a single prompt and sends it to Claude. In Claude Academy's "Building with the Claude API" course, this is "Create the Final Prompt", the sixth and last step of a retrieval-augmented generation (RAG) pipeline.